A business owner knows things about applicants that never appear on paper, including a trusted reference, fit with the existing crew, and how the interview went. A screening result phrased as "Marcus is your hire." overrides that knowledge and misplaces responsibility for the choice. Anthropic's hiring-screener skill, included in the small-business plugin, uses that line as its example of bad handling. It tells Claude to deliver a ranking by the rubric and leave the decision about whom to hire with the owner.